Suppose a Microsoft Entra administrator restricted Claude's Microsoft 365 connector to one group, and now the whole tenant should be able to connect again. Undoing the limit takes one change in two places. In the Microsoft Entra admin center, open **M365 MCP Client for Claude** and **M365 MCP Server for Claude** under **Enterprise applications**, and in the **Properties** of each, switch **Assignment required?** to **No**.